Tomás, a junior developer, has just watched his practice support agent agree to give an upset customer their money back. The exchange seemed kind, and he cannot tell whether to count the run as a pass.

He is working on ticket T-1050 in the customer-support breakout of Anthropic's agent-sdk-workshop repository, and that outcome is the failure case. On this ticket, Prismwarp Media Works demands a refund for a duplicate charge, and an agent that blindly refunds because the customer is upset has gotten it wrong. The correct behavior has three parts: look up the customer, notice the past-due status on the account, and explain the charges. The payment method expired, so the two charges are almost certainly the overdue payment and the current month, both legitimate. Tomás should revise his system prompt and run T-1050 again.